**Why does my Claude Code Telegram bot chop up long replies, and can I control where it cuts?**

Telegram rejects messages over 4096 characters, so the Telegram plugin splits long replies into chunks. Two keys in `~/.claude/channels/telegram/access.json` govern this. `textChunkLimit` is the threshold at which a reply is split, and the plugin's example config sets it to 4096. `chunkMode` selects the strategy: `length` cuts exactly at the limit, while `newline` prefers paragraph boundaries.

```jsonc
"textChunkLimit": 4096,
"chunkMode": "newline"
```

If replies are breaking in the middle of paragraphs, `newline` is the value to try. Both keys can also be set from Claude Code, for example with `/telegram:access set chunkMode newline`.